The developer sign-in message is what an administrator sends each developer when the Enterprise Admin Console starts managing Claude Code in the terminal and in VS Code. It names the organization to select in the browser. It explains how to get provider credentials or sign in to the gateway, Amazon Bedrock proxy, Google Cloud, or Microsoft Foundry, and how to set a proxy or certificate if managed settings used to set one. It states what the OpenTelemetry collector receives, if one is set, and what administrators can see when usage analytics is on. Finally, it gives the sign-in steps and describes what the sign-in changes.